Non-streaming mode under server-side fallback, the Claude API beta that retries refusals on another model, returns `content` with the `fallback` blocks first and the fallback model's content after them. If the first model wrote something before refusing partway, that output is omitted from `content`, and the fallback model begins without it. The omitted output is still billed and appears in `usage.iterations`. A request that enables Resumable Messages is an exception, since different rules decide which blocks stay in `content`.